A magazine editor wants the articles in her Notion calendar that are in review, tagged "travel", assigned to one writer, fact-checked and still missing attachments. Her developer needs the right comparison word for each column.

The Notion API reference in Anthropic's claude-tag-plugins repository (notion-api skill) assigns conditions by property type:

- `select` and `status` take `equals`, `does_not_equal`, `is_empty` and `is_not_empty`.
- `multi_select`, `people`, `relation`, `created_by` and `last_edited_by` take `contains`, `does_not_contain`, `is_empty` and `is_not_empty`.
- `checkbox` takes `equals` and `does_not_equal`.
- `files` takes `is_empty` and `is_not_empty`.

The review stage, a `status` property, needs `equals`. The tag (`multi_select`) and the writer (`people`) need `contains`. The fact-check box uses `equals`, and the attachments column uses `is_empty`.